`claudeAiImport.exportEnabled` (boolean, default false) lets users of Claude Desktop on 3P (third-party deployments) export their Claude data on the device as a zip file for import on another device. It does nothing unless import is enabled, and it does not cover the `/export` command. The zip can hold sessions, projects and their files, memory, scheduled tasks, saved skills, uploaded plugins, artifacts other than live artifacts, some app preferences, and local MCP server commands. Passwords or API keys in them are included, so treat the file as sensitive data.

```json
{ "claudeAiImport": { "enabled": true, "exportEnabled": true } }
```